# Message Batches API and server-side fallback

The Message Batches API, which processes Claude Messages requests asynchronously in groups, does not support server-side fallback. That feature is controlled by the Messages API parameter `fallbacks`, and a batch request that includes `fallbacks` gets a validation error. Refused requests from a batch are handled by retrying them instead.